`report.html` is the page that the hillclimb report builder produces, and it is the deliverable of a hillclimb eval. The `build-eval` grading sign-off uses it as well. Custom pages supplement it by covering things it does not show; with the lite report, examples are a chart, the diff on the page or a dashboard. Such a page links to `report.html` for everything else.